**Q: Does my JSON schema survive a server-side fallback? My stream parser choked on half an object once.**

With `fallbacks` (beta, Claude API), the structured outputs format carries over unless an entry clears it. Under `server-side-fallback-2026-07-01`, a `null` `output_config` or a `null` `format` on the entry clears it. Under `server-side-fallback-2026-06-01`, an entry's `output_config` that has no `format` clears it.

The half object likely came from a refusal partway through the stream. Unfinished JSON from the refusing model can appear ahead of the `fallback` block, so parse the last `text` block instead of joining them all.

Also plan for refusals: a request with a schema might get no fallback.